# Troubleshooting: Claude Isn't Using My Calendar

This entry covers cases where Claude's Google Calendar connector is missing or isn't active in a conversation.

**Google Calendar isn't in my connector list.**
The plan tier doesn't exclude you, since Free, Pro, Max, Ultra, Team, and Enterprise all offer the connector. On a Team or Enterprise plan, however, it stays out of your list until an Owner or Primary Owner enables it for your organization. Ask one of them to do so.

**The connector's page has no button labeled Connect.**
The label varies. After you select **Google Calendar** in the Connectors directory at claude.ai/customize/connectors, the page may show **Connect to Claude** or **Add** instead. Select the one you see, then sign in to Google and grant the permissions requested.

**I can't tell whether sign-in worked.**
Visit claude.ai/customize/connectors/yours. A finished connection appears as Google Calendar in that list without a **Connect** button.

**It's connected, but Claude doesn't use it in this conversation.**
Connecting and turning on are separate steps. You connect a single time from connector settings, and Claude can then use the calendar in conversations where the connector is turned on. At the lower left of the message box, select **+**, locate **Google Calendar** under **Connectors** or **Plugins**, and turn it on.

**My work meetings are in Outlook or Teams.**
The Google Calendar connector is the wrong choice for those calendars. Organizations on Outlook or Teams calendars should use Claude's Microsoft 365 connector.